No API keys to manage and no credentials to store: that is how Anthropic described, on June 18, 2025, connecting Claude Code securely to a developer's existing accounts through remote MCP servers, which vendors run to expose tools and resources from their services. A single authentication to the server is the user's step, after which Claude Code takes care of what remains. The feature behind this is Claude Code's native OAuth support for remote MCP servers.